Six products are named in Anthropic's product guide as members of the broader Claude product family: Claude Chat, Claude Cowork, Claude Code, Claude for Microsoft 365, the Claude Platform, and Claude Managed Agents. Sitting inside the same family is the application that Anthropic built for every digital step of life science, which is in beta and is called Claude Science.